**User profiles and customer information**

User profiles for platforms built on Claude can be created and used without sharing identifying information about end customers. Anthropic gives each profile an opaque ID, and that ID holds no customer details. One kind of data must be kept out: don't include protected health information (PHI) in a user profile, because the user profiles API isn't a HIPAA-eligible service.